**Q: Every single model call from our self-hosted Claude Managed Agents server fails, and the proxy complains about `metadata.user_id`. Which switch disables it?**

There is no such switch. On `anthropic`, on `foundry`, and on `gateway` with `format: anthropic-messages`, the server always sends `metadata.user_id` with each model call. If the provider or a proxy rejects the field, every call fails, which matches what you see. The proxy has to accept the field.

You do control the value. `inference.metadata.user_id` (`CMA_INFERENCE__METADATA__USER_ID`) sets one identifier that goes out with every model call, and the startup log prints it. Leave the setting unset, and the server sends the label `cma-server` instead.